Suppose a Claude Enterprise MCP tunnel is served from two places, each with its own copy (install) of the tunnel stack, and you want to shut one down while keeping the tunnel and its connectors. The procedure for that is removing one cluster or host. If nothing else would be left serving the tunnel, the situation calls for a different task, which is removing the whole tunnel.